The Model Context Protocol (MCP) Authorization Interest Group leaves authentication of end users to MCP clients out of its scope. Its charter treats the way a host application authenticates its own users as a concern of the host and not of the protocol. The group's subject is MCP authorization, so that question is not one it takes up.